**Why listing before streaming can miss a thread's first event**

Suppose a client in Claude Managed Agents (beta) reacts to `session.thread_created` for a workflow run thread by listing its events and only then connecting to its stream. The list may come back empty, since the thread's first event is written after the creation event, and the stream won't replay anything emitted before the connection. Reversing the steps closes that gap: connect to the stream, fetch the list, and ignore any streamed event with an `id` (`ID` in C# and Go) that the list contained.